`version` is an optional field on each entry in the `skills` array of an agent in Claude Managed Agents (beta). It either pins the attached skill to a specific version or takes the value `latest`, which is also the default when the field is omitted. Both pre-built Anthropic skills and custom skills accept it. This Python entry sets it explicitly:

```python
{
    "type": "custom",
    "skill_id": "skill_01AbCdEfGhIjKlMnOpQrStUv",
    "version": "latest",
}
```